**Q: Metrics for whether Claude's self-checking loop is paying off?**

A: Anthropic's AI-native SDLC playbook names three for its feedback-loop play, in which Claude runs tests, builds or screenshot diffs and iterates until the check passes. The leading indicator is the first-pass CI success rate for agent-written changes, which the playbook says the CI system already supports. Two lagging indicators follow. The first is review time per pull request, taken from PR metadata; the playbook expects it to fall once the tests catch what reviewers used to catch. The second is the change failure rate, drawn from an incident tracker.